Moving from Claude Opus 5 to Claude Opus 5.5 lowers the price of Claude's speed option from $10 / $50 to $8 / $40 and removes a requirement: the older model is a research preview on the first-party Claude API and needs `fast-mode-2026-02-01` as a beta in Messages API requests, while the newer one needs no beta flag. Going further to Claude Opus 5.6 loses the option unless its docs page lists that model. The option is fast mode.